**Changing, pausing and stopping Claude Tag routines**

A routine in Claude Tag, a task Claude repeats on a schedule, is managed by messaging Claude in ordinary language. To change or pause one, describe the change, for example "pause the Monday digest until I say I'm back." To stop one, name the routine, for example "stop the Friday status." Anyone in the channel can make these requests, because routines belong to the channel.